Rafael, a DevOps engineer, listed a plugin that lives in a subfolder of his company's monorepo. He mistyped the folder name, and nothing complained until he tried to install the plugin.

His entry in the Claude Code plugin marketplace file, `marketplace.json`, uses a `git-subdir` source, the type meant for a plugin in a subdirectory of another repository:

```json
{ "source": "git-subdir", "url": "your-org/monorepo", "path": "tools/my-first-plugin" }
```

Claude Code first fetches a `github`, `git-subdir` or other remote source at the moment the plugin is installed. `claude plugin validate` stays within the marketplace directory, so a wrong `path` here, or a wrong `repo` in a `github` source, goes unnoticed by validation and surfaces at install.

To confirm that a remote entry is correct, Rafael installs that plugin from the marketplace on his own machine before his team uses it.